Diego expects to reword his server's description several times while the npm package itself stays untouched. Every publication needs a new number, but bumping the package for a wording change feels wrong. The MCP Registry (in preview), which lists Model Context Protocol (MCP) servers, suggests semantic prerelease versions whenever you anticipate republishing without changing the package or remote URL. The suffix goes on the server `version` in `server.json` only:

```json
{
  "version": "1.2.3-1",
  "packages": [
    {
      "registryType": "npm",
      "identifier": "@my-username/my-server",
      "version": "1.2.3",
      "transport": { "type": "stdio" }
    }
  ]
}
```

Diego needs to plan this ahead. Semantic versioning sorts `1.2.3-1` before `1.2.3`, so if server version `1.2.3` is already published, a later `1.2.3-1` will not be marked "latest".